Finding FDA guidance documents relies on WebSearch, searching for similar trials relies on the ClinicalTrials.gov MCP server, and calculating sample sizes relies on two Python dependencies, `numpy` and `scipy`. Together these make up the listed requirements of the Clinical Trial Protocol skill, the Claude Code skill in the GitHub repository anthropics/healthcare that generates preliminary protocols for medical devices or drugs.